When scheduled sessions are missing from `session_history`, the plan's log of completed sessions, the law student is falling behind, and Claude is given two options: compress coverage, or point out the gap and ask. The opposite situation, a student running ahead of schedule, calls for opening up time for deeper weak-subject drilling. Both instructions belong to the study-plan skill of the claude-for-legal law-student plugin, which Anthropic publishes on GitHub.